**An onboarding step that is not needed**

A team lead is writing a setup guide for new developers. Out of habit from other tools, she has added a line telling everyone to find and disable usage statistics and error reports after installing their terminal coding assistant.

She can delete that line. The standalone Claude Code command-line tool, signed in through Claude for Government, does not send telemetry to Anthropic. Two layers keep it that way. The managed settings that connect Claude Code to Claude for Government turn off usage telemetry and error reporting to Anthropic from the first launch. After the developer signs in, the organization's settings keep both off.

Because the period before sign-in depends on the managed settings, her guide should instead have developers confirm that those settings are in place before they first launch Claude Code.